**Q: What happens behind the scenes when I schedule a task in Claude Cowork? Does it keep going inside the chat where I set it up?**

It doesn't stay in that conversation. When you create a scheduled task in Claude Cowork, Claude saves your prompt as the task's instructions and then runs those instructions at the cadence you chose. Each scheduled task runs as its own Cowork session. Once the results are ready, you review them the same way you would for any other Cowork task. To see upcoming and past runs, click "Scheduled" in the left sidebar.